The `/legal-clinic:client-intake` skill in Anthropic's legal-clinic plugin tells Claude to look for a supervisor's practice-area guide at this path:

```
~/.claude/plugins/config/claude-for-legal/legal-clinic/guides/<practice-area>.md
```

If a guide is there, its intake questions, red flags and good-fit criteria replace the skill's generic defaults. The path depends on which practice area the intake lands in, so when an intake begins before the area has been routed, the skill instructs Claude to check for the guide again once routing is done.